**Q: I've run an in-house team for years, and my assumption is that Anthropic's legal plugins hand every company the same boilerplate. Fair?**

That isn't how Anthropic designed them. Every one of the 12 practice-area plugins it released for Claude, each a package of tasks for a specific legal role, starts with a short setup interview that learns the team's practice. The interview covers four things that Anthropic names: the team's playbook, its escalation chain, its risk calibration and its house style. The stated purpose is for Claude's answers to be tailored to the team and not generic. The interview applies across the whole set, from Commercial Legal and Litigation Legal to Law Student and Legal Builder Hub.